**Q: My agent runs on Claude Haiku 4.5. Which stronger models can it ask for guidance?**

Use the advisor tool (beta), which lets a faster executor model consult a higher-intelligence advisor model mid-generation. A Claude Haiku 4.5 executor accepts these 17 advisors:

- Mythos and Fable: `claude-mythos-5-2`, `claude-fable-5-2`, `claude-mythos-5-1`, `claude-fable-5-1`, `claude-mythos-5`, `claude-fable-5`
- Opus: `claude-opus-5-6`, `claude-opus-5-5`, `claude-opus-5`, `claude-opus-4-8`, `claude-opus-4-7`, `claude-opus-4-6`
- Sonnet: `claude-sonnet-5-6`, `claude-sonnet-5-5`, `claude-sonnet-5`, `claude-sonnet-4-6`
- Haiku: `claude-haiku-5-5`

In a Messages API request, the executor goes in the top-level `model` field and the advisor goes in the `model` field inside the tool definition.